**Q: Copying a bit of pagination logic between just two MCP tools is fine, surely? I'd normally wait for a third use before refactoring.**

The Node/TypeScript guide in the mcp-builder skill of Anthropic's anthropics/skills repository sets the threshold lower. It says to "NEVER copy-paste similar code between tools", and it tells you to extract logic into a function if you find yourself writing it twice. Pagination is one of the operations that it names explicitly as something to share, along with filtering, field selection and formatting. It also says that authentication and authorization logic should be centralized. The guide covers v1 of the MCP TypeScript SDK and is meant for projects that already depend on v1.